An HR business partner at a retail chain has finished drafting new wording on remote work and wants to know what else in the employee handbook it might disturb before it goes in. The handbook-updates skill is built for this. It is part of Anthropic's employment-legal plugin, titled Employment Counsel, in the anthropics/claude-for-legal repository on GitHub. The skill diffs a proposed handbook change against the current version, then flags ripple effects and impacts on state supplements, which modify handbook sections for particular states. Its description says to use it when a user says "update the handbook", "add this to the handbook" or "handbook change", or has a policy ready for insertion. With her policy drafted, she can say "add this to the handbook". Like every output of the plugin, the result is a draft for attorney review.